**What did SEP-2575 actually want changed in MCP? Short version, please.**

It proposed dropping the initialization handshake. SEP-2575, created on 2025-06-18, set out to make stateless operation the default for the Model Context Protocol (MCP). The handshake was the step that established session state between client and server, and the proposal called for removing it and putting discrete, stateless alternatives in its place. With that change, a server can process each request independently. The stated benefits were simpler server-side logic and a path to robust, scalable deployments. SEP-2575 records the design as accepted and omits later changes; the current MCP specification and its changelog are authoritative.